After upgrading Claude Code on a build server, Lars found an unfamiliar line in the logs of a job that goes through his company's proxy. The job had finished normally, and he wondered whether his model choice had been rejected or swapped.

```text
[claude-code:unrecognized_model] {"model":"my-proxy-model","query_source":"sdk"}
```

Neither happened. Claude Code writes this line when it sends a request for a model ID that the installed version doesn't recognize and no `modelOverrides` settings entry maps that ID to a model it does recognize. The request still goes out with the ID exactly as Lars configured it.

The upgrade explains the timing: before v2.1.233, Claude Code wrote no line in this case. If the proxy name is deliberate, Lars can stop the line by adding a `modelOverrides` entry whose key is an Anthropic model ID and whose value is `my-proxy-model`.